**Planning note: dividing the Vertex AI course among a team**

Three engineers are preparing to build with Claude on Vertex AI, and each will lead a review of one part of "Claude with Google Cloud's Vertex AI", a course offered by Claude Academy. The course runs through Accessing Claude with the API, Prompt evaluation, Prompt engineering techniques, Tool use with Claude, Retrieval Augmented Generation, Features of Claude, Model Context Protocol, and Agents and workflows, and it ends with a Final assessment. The team assigned three of these modules.

**Engineer A takes Prompt evaluation.** The assignment covers a typical eval workflow (eval is short for evaluation), generating test datasets, running the eval, and both grading lessons, one model-based and one code-based.

**Engineer B takes Tool use with Claude.** This module begins with an introduction and a project overview. It moves to tool functions and tool schemas, then to handling message blocks and sending tool results, and then to multi-turn conversations with tools and using multiple tools. Its final four lessons concern the batch tool, tools for structured data, the text edit tool and the web search tool.

**Engineer C takes Model Context Protocol (MCP).** After an introduction, the lessons cover MCP clients, project setup, defining tools with MCP, the server inspector and implementing a client. Resources receive two lessons, one on defining them and one on accessing them. Prompts also receive two, one on defining prompts and one on using prompts in the client. An MCP review lesson comes before the module's quiz.